**A timestamp with no time zone**

A developer's weekly report for an engineering manager lists local sessions, the ones that run on users' machines, through Claude Platform's Compliance API. His date library prints the start of the window as `2024-03-01T00:00:00`. The local session list (`GET /v1/compliance/apps/sessions/local`) refuses it with HTTP 400 `invalid_request_error`:

```text
created_at.gte: Input should have timezone info
```

That endpoint rejects any timestamp lacking an offset from UTC. Compliance API time filters, meaning the `created_at.*` and `updated_at.*` parameters, should carry RFC 3339 timestamps with an explicit UTC offset. Either of these forms works:

```text
2024-03-01T00:00:00Z
2024-03-01T00:00:00+00:00
```

He changes the formatter so that every time filter in the report includes the offset, then resends the request.